**The `schedule` of a Claude Managed Agents deployment**

A deployment's `schedule` in Claude Managed Agents combines a standard 5-field POSIX cron expression, at minute granularity, with a `timezone` given as an IANA id.

```
schedule:{type:"cron", expression, timezone}
min hour dom month dow
```

The response includes `schedule.upcoming_runs_at`, the next fire times, for confirming the setup. Times are literal local wall-clock times. At a daylight saving change, spring-forward times that do not exist are skipped and fall-back times fire twice. If that matters, avoid 1–3 AM or use UTC.